While testing, a graduate student uploaded the wrong dataset to the Claude API. She has the file's ID and her API key, and she would like to remove the upload from her terminal without writing a program.

One curl command to the Claude API's Delete File endpoint does it. With the file's ID in `FILE_ID` and the key in `ANTHROPIC_API_KEY`, she runs:

```bash
curl https://api.anthropic.com/v1/files/$FILE_ID \
    -X DELETE \
    -H 'anthropic-version: 2026-10-21' \
    -H "Authorization: Bearer $ANTHROPIC_API_KEY"
```

The `-X DELETE` option sets the HTTP method, the URL ends with the file's ID, `anthropic-version` is set to `2026-10-21`, and the key travels as a bearer token in the `Authorization` header. This form targets the direct API at `api.anthropic.com`. A successful call returns status 200 with the deleted file's `id`.